**Switching off tool search, the domain check, or bundled skills**

Administrators sometimes need to change built-in behavior of terminal Claude Code across an organization. To remove the bundled skills and workflows, they use **Disable bundled skills and workflows**. To have WebFetch bypass its domain safety check, they set **Skip WebFetch domain check**. At a gateway, Claude Code 2.1.359 and later relies on MCP tool search until **Enable tool search** is turned off. All three controls are in the Enterprise Admin Console at **Organization settings > Desktop 3P > Capabilities**.